**Which decision wins when Claude Code hooks disagree**

Suppose several hooks weigh in on one tool call in Claude Code and reach conflicting results. Preventing the call ranks highest. Ending the turn for a later resume comes second, requesting user confirmation third, and skipping the permission prompt last. A hook that approves a call therefore cannot override another hook that denies, defers or asks. Written with the values of `permissionDecision`, the order for `PreToolUse` hooks is `deny` > `defer` > `ask` > `allow`.